# Cobrowse JWT Authentication in the Zoom Plugin

Anthropic's knowledge-work-plugins GitHub repository contains a partner-built Zoom plugin, a Claude plugin for planning, building, and debugging Zoom integrations. One of its skills, `cobrowse-sdk`, includes a short guide to authentication at `partner-built/zoom-plugin/skills/cobrowse-sdk/concepts/jwt-authentication.md`. The guide covers the JWTs (JSON Web Tokens) used with Zoom Cobrowse, and its advice addresses three questions.

**Where a token is made.** The guide places token generation on the server. A Cobrowse JWT is generated from two credentials, the SDK key and the SDK secret, and the work is done server-side. The accompanying warning reads "Never expose SDK secret client-side." The prohibition names the secret specifically, and no exception is listed.

**How long a token lasts.** On lifetime, the guide says "Issue short-lived tokens." It states this as a general guideline and gives no figure in minutes or hours.

**Who a token is for.** Two roles are named, the customer and the agent. The guide's instruction is "Generate different tokens for customer and agent roles," so an integration that follows it does not hand one JWT to both sides.

Taken together, the three points describe a server that holds the SDK key and SDK secret and produces a short-lived JWT for the customer and another for the agent. For further reading, the guide points to two references, listed as "Authorization (official)" and "Get Started."